**Leads of the MCP Filesystems Working Group**

The Filesystems Working Group of the Model Context Protocol (MCP) has three Leads. Sambhav Kothari (GitHub @sambhav) and Daniel Temesgen (GitHub @DanielTemesgen) are both from Bloomberg, and Ola Hungerford (GitHub @olaservo) is from Nordstrom. The group's charter gives the term of each of the three as "Initial". They lead the group whose mission is to align MCP Resources with general filesystem semantics.